**Q: Which parts of a Claude response does the effort setting actually touch?**

All of the output. The effort parameter applies to every token Claude produces: text responses and explanations, tool calls along with their function arguments, and thinking whenever thinking is active. Since it isn't tied to one kind of token, effort works whether or not thinking is on.

The practical result is that a single Claude model can handle both thorough jobs and token-efficient ones, depending on the level you send (`output_config.effort` in the Messages API). If your app uses tools, watch that area when you turn the level down, because lower effort leads Claude to make fewer tool calls and keep them terser.